**I never wrote `additionalProperties` anywhere, yet the schema my Claude SDK helper sends has it on every object. One of my string formats vanished too. Bug?**

Neither is a bug. Most Claude SDK helpers for structured outputs transform schemas that use unsupported features, and both changes belong to that process. One step adds `additionalProperties: false` to all objects in the schema. Another filters string formats down to the supported list, so a format that isn't on that list doesn't make it into the schema Claude receives.

Those steps come alongside the removal of unsupported constraints like `minLength` or `maximum`, which get added to field descriptions. None of this applies to the Java SDK, which doesn't transform schemas and instead rejects unsupported constraints through local schema validation.